**`_state.json.harness_paths` and `--approve-harness`**

`harness_paths` is a list of paths in `_state.json`, the state file of the `/claude-api hillclimb` loop that improves a Claude-powered app against an eval. If a round's patch touches any path on that list, the next eval run stops for `--approve-harness`. The right response is to show the user the diff and wait for their OK. Such a round is not run unattended.